# Decision Guide: Zoom Video SDK Callbacks Are Not Firing on Windows

Suppose `joinSession()` has returned success in a Windows app built on the Zoom Video SDK, but `onSessionJoin()` never fires. The Zoom plugin's Windows troubleshooting guide identifies a missing Windows message loop, the code that retrieves and dispatches a thread's queued messages, as the #1 cause of silent callbacks such as `onSessionJoin` and `onUserJoin`. Its diagnostic checklist asks five questions.

**1. Is there a message loop?** Search the code for `PeekMessage` or `GetMessage`. The call must be on the same thread that calls `joinSession()`. If none exists there, add one.

**2. Is the loop running?** Put a log line in it, which should print continuously:

```cpp
std::cout << "Processing messages..." << std::endl;
```

A callback that blocks also blocks the loop and prevents message processing. Examples are `std::this_thread::sleep_for` or an infinite `while` loop inside `onSessionJoin()`. The plugin's fix is to keep callbacks fast and to use async or threading for long operations.

**3. Is the delegate registered?** The delegate is the object that implements the callbacks, and `sdk->addListener(delegate)` must be called before `joinSession()`.

**4. Are all delegate methods implemented?** A class implementing `IZoomVideoSDKDelegate` can go wrong in two ways. If a pure virtual method is missing, the build stops with a compile error. If a method has the wrong signature, that callback is not called. Methods the app doesn't need are written as empty implementations.

**5. Is the SDK initialized?** Check the return value of `initialize()`.